Mei, a freelance developer, has inherited a client's agents that run on Claude through Google Cloud. She wants to see which recent runs failed to start, and her old snippet puts an Anthropic API key after `Bearer`, which the client never gave her.

On Google Cloud (Anthropic managed), the bearer token is a Google access token. A request to List Deployment Runs, the Managed Agents beta endpoint that lists each firing of a deployment, obtains it inline from the `gcloud` command-line tool:

```bash
curl https://claude.googleapis.com/v1/projects/$ANTHROPIC_GOOGLE_CLOUD_PROJECT/locations/global/workspaces/$ANTHROPIC_GOOGLE_CLOUD_WORKSPACE_ID/invoke/v1/deployment_runs \
    -H 'anthropic-version: 2026-10-21' \
    -H 'anthropic-beta: managed-agents-2026-04-01' \
    -H "Authorization: Bearer $(gcloud auth application-default print-access-token)"
```

The shell runs `gcloud auth application-default print-access-token` and places its output in the `Authorization` header. In the response, Mei looks for runs whose `error` is non-null, which marks a creation failure.